Marcus manages a property-rental startup and is testing an agent that should post maintenance alerts to his staff. The chat integration isn't connected, yet he wants to see exactly what the agent would have sent.

The outbox mock from Anthropic's launch-your-agent skill, a Claude Code skill for Claude Managed Agents, gives him that view. The agent writes each would-be action as a JSON file to this path:

```
/mnt/session/outputs/outbox/<seq>-<action>.json
```

Each file uses the same payload shape the real call would take. For the skill's `slack.post_message` template, a file could hold:

```json
{"channel": "maintenance", "text": "Unit 4B reports a leaking tap."}
```

Marcus can open the folder and read it like a queue of "what it would have done." The outbox mock is the skill's default mock style, and it works unattended and on deployments.